**Opened Claude Code in a new folder and even my personal hooks from `~/.claude/settings.json` didn't fire. I thought trust only applied to project settings?**

It covers more than project settings. Claude Code checks workspace trust before running any hook that comes from a settings file, and in an interactive session it withholds hooks from all settings files, your own `~/.claude/settings.json` included.

They stay held back until you accept the workspace trust dialog, the prompt where you tell Claude Code you trust the folder. Accepting it for a parent directory also works, provided that directory's trust extends to the folder you are in. Non-interactive sessions, such as `claude -p` runs, follow a different rule: they skip the dialog and treat the folder as trusted.